**I'm streaming from the Claude Messages API, and the stream sometimes sits idle for a few seconds, then a status note shows up. Should I treat that gap as a failure and retry?**

Leave it alone. A delay of several seconds ahead of a progress update is ordinary behavior in a stream. Progress updates are the short notes Claude writes between tool calls, each delivered as a thinking block just before the tool call it introduces. You see their text when `thinking.display` is `"updates"` and the request carries the `thinking-display-updates-2026-08-18` beta.

If your client watches for stalls, allow for a gap of that length before an update. Once the block's text arrives, show it as the status line for the step.